**Response templates and the risk matrix in Anthropic's Legal Productivity Plugin**

Response templates in Anthropic's Legal Productivity Plugin are replies that a legal team defines for common inquiries. They support variable substitution, and they come with built-in escalation triggers for situations in which a templated response should not be used. The plugin's risk assessment matrix is customizable as well, so an organization can adjust it to fit its own risk appetite and classification scheme.